A developer at a sports-news site forecasts Claude API spend in a spreadsheet: tokens multiplied by the standard rate. His token counts match the logs, yet the invoice keeps exceeding the forecast.

Price modifiers can explain such a gap. Request parameters such as `speed` and `inference_geo` can be billed at a premium over the standard rate. Token counts alone do not show this, so a profile built only from them misses the extra charge.

A cost profile therefore includes a search of the request-building code for `speed`, `inference_geo` and any other parameter billed at a premium. He finds that the live match-recap path sets `speed`, left over from an earlier experiment. He takes the applicable rate from Anthropic's current Pricing page and reprices that path's requests in the spreadsheet, separately from those billed at the standard rate.